A game studio's platform manager has set an input-token cap on the localization team's workspace. The team's producer asks whether that number is now the only one they must stay under, or whether the company-wide ceiling still matters. Both apply. In the Claude API, a workspace rate limit of type `input_tokens_per_minute` or `input_tokens_per_minute_cache_aware` applies alongside the organization's limit, not in place of it.

So the manager tells the producer that giving a workspace its own limit does not remove the organization's limit from the picture. This holds for either type, even though they count differently: `input_tokens_per_minute` includes cache reads and `input_tokens_per_minute_cache_aware` leaves them out. The workspace's limits can be listed with the beta endpoint `GET /v1/organizations/workspaces/{workspace_id}/rate_limits`.